Claude API samples for C# can leave out imports for LINQ, generic collections, tasks and file I/O. Whether such a sample builds depends on the project file. If the setting that the Anthropic C# SDK samples rely on is absent, add whichever of `using System.Linq;`, `using System.Collections.Generic;`, `using System.Threading.Tasks;` and `using System.IO;` the code requires. Projects generated by `dotnet new console` have that setting turned on, and it is named `ImplicitUsings`:

```xml
<ImplicitUsings>enable</ImplicitUsings>
```